**Teams chat search in Claude Desktop returns a consent link instead of results. What's the fix?**

A permission is missing. In third-party deployments, Claude Desktop v2.26454.0 (2026-10-06) changed Teams chat search in the Microsoft 365 connector to need `ChannelMessage.Read.All`. Without that permission, searches returned a message with a consent link.

The fix had three steps:

1. Grant Entra admin consent.
2. Set the connector's Access field (`scope`) to the permissions the connector already uses plus `ChannelMessage.Read.All`.
3. Have users reconnect.

In the second step, keep the existing permissions in `scope` and add the new one to them.